Sending Claude the same long document twice in a row can mean that the document is fully processed twice, with none of the first round of work reused. This happens because the computation done on the input, including tokenizing and embedding it, is thrown away as soon as the response goes out. That is how Claude handles requests when prompt caching, the feature that saves such work in a cache, is not enabled.